**Q: What are the parameters and return type of `prewarm()` in the TypeScript Agent SDK? Can it hang forever?**

`prewarm()` is an alpha function, available in v0.3.282 or later, that starts a spare Claude Code process for a session you assign later with `claim()`. Its signature is:

```typescript
function prewarm(params?: {
  options?: Options;
  initializeTimeoutMs?: number;
}): Promise<SpareProcess>;
```

The promise resolves to a `SpareProcess` once the spare is ready to claim. `options` is optional and has the same `Options` type that `startup()` accepts. The wait is bounded by `initializeTimeoutMs`, the maximum number of milliseconds allowed for the spare's initialization, which defaults to `60000`. If the spare doesn't finish initializing within that time, the promise rejects with a timeout error.